A sheet-music exporter saved a waltz that lacked its last forty bars, yet the arguments looked well formed. Claude Opus 5.6 had reached the output limit while streaming the file's contents to a tool with `eager_input_streaming`.

The Python SDK's tolerant parser turns a cut-off tool input into a valid-looking partial object, so the input alone may not reveal the problem. The `stop_reason` does:

```python
tool_uses = [b for b in response.content if b.type == "tool_use"]
if response.stop_reason in ("end_turn", "refusal") or not tool_uses:
    break
if response.stop_reason == "max_tokens":
    raise RuntimeError("tool input truncated; retry with a higher max_tokens")
```

Because the `max_tokens` test follows the no-tool exit, a truncated text-only reply just leaves the loop. The error fires only when the truncated turn includes tool calls. Those calls are not executed, and the remedy is a retry with a larger `max_tokens`.